Passing a plain string as the model name was the first thing the developer of a board-game rules assistant tried in Swift. Later, he also wants to test a Claude model ID for which his installed package version has no constant.

In Claude for Foundation Models, a beta Swift package for Apple's Foundation Models framework on the OS 27 betas, a model is identified by a `ClaudeModel` value. The usual route is a compiled-in constant, with `auth` holding the app's credential:

```swift
ClaudeLanguageModel(name: .opus5_5, auth: auth)
```

For an ID that isn't compiled in, he builds the value and states what the model accepts:

```swift
let model = ClaudeModel(
  id: "claude-experimental-x",
  capabilities: .init(samplingParams: false, effortLevels: [.low, .high])
)
ClaudeLanguageModel(name: model, auth: auth)
```

The declaration matters because the package uses it to decide which request fields to send, and a field that the model rejects causes a hard error.